A competitive intelligence researcher comparing rival programs needs the same details for every trial, from enrollment to why it is relevant. The Clinical Trial Forecast skill in the anthropics/life-sciences GitHub repository gives Claude a fixed format for this in its `trial_checklist_condense` prompt. The trial card, `card_markdown` (at most 250 words), follows this pattern:

```
**NCT / acronym — asset (mechanism), sponsor** · phase/status · N · design (comparator, background therapy) · population · primary endpoint@timepoint · headline results per arm (responder n/N or mean±SD, placebo-adjusted difference with CI) or expected readout · met primary? · sites/countries · data-quality / estimand notes · why it matters for: {{goal}}
```

The bold header identifies the trial, drug and sponsor. The middle fields describe size, design, population, the primary endpoint at its timepoint, results and whether that endpoint was met. The closing fields cover locations, data-quality and estimand notes, and relevance to `{{goal}}`, the report goal.